Looking for a Save button on a deck that Claude built won't turn one up, because each change is saved as it's made. Edits can come from your own hands, from a comment left for Claude, or from a request typed into the conversation. Those are the three methods of revising a presentation in Claude Slides.